The `secret` field (`Secret` in C# and Go) is a per-session credential that a work item can carry when a self-hosted Claude Managed Agents worker claims it. Self-hosted sandboxes are in beta. The worker uses this value in place of the environment service key, `ANTHROPIC_ENVIRONMENT_KEY`. Pass it only into the sandbox that serves the matching session, keep it out of images and shared volumes, and never write it to logs.